**A repository leaves a Claude Security scan project**

To learn who took a repository out of a Claude Security scan project, read the `actor` field of the matching record in the Claude Compliance API feed (`GET /v1/compliance/activities`). The record identifies the repository with `asset_id`, gives the project it left in `scan_project_id`, and includes `workspace_id`. Such removals are `ClaudeSecurityScanProjectAssetRemoved` objects of type `claude_security_scan_project_asset_removed`, and this request narrows the feed to them:

```
GET /v1/compliance/activities?activity_types[]=claude_security_scan_project_asset_removed
```